A `pricing.overrides` row in a Claude apps gateway's `gateway.yaml` replaces more than the standard list price of its model on its upstream. Its rates also replace the higher fast mode rate, so fast and standard requests meter at the same rates. Web-search requests are unaffected by the row: they stay at the $0.01 list price, times the `pricing.multiplier` value.